**Why does the Claude Tag Terraform provider ignore a `deletion_protection = false` that I add in the same run as the removal?**

The provider takes that argument from state and doesn't consult your configuration for it. Until an apply has recorded `false`, state still says `true`, so the plan that would remove the channel fails. One apply can't do both jobs.

First apply the change to the `anthropic_beta_claude_tag_slack_channel` block:

```hcl
deletion_protection = false
```

Then remove the channel in a later run, by `terraform destroy`, by deleting the block, or by changing `slack`. If Claude is on in the channel, the API normally refuses removal until you've applied `enabled = false`. Removal erases sessions and memory for good. The Claude Tag API is in beta and available to Claude Enterprise organizations only.